During rehearsals, a theater's backstage assistant resends 200,000 tokens of script and cue sheets with each crew question, paying full price for identical text every time.

Prompt caching on Claude Fable 5.2 fits: the repeated material is written to a cache, and later requests read it. Writing costs more than ordinary input, and reading costs far less.

| Operation | Per million tokens | For 200,000 tokens |
| :-- | :-- | :-- |
| Base input | $8 | $1.60 |
| 5-minute cache write | $10 | $2.00 |
| 1-hour cache write | $16 | $3.20 |
| Cache read | $0.20 | $0.04 |

The first request is therefore dearer than before. One 5-minute write plus one read totals $2.04, against $3.20 for two uncached requests. A prompt that is written and never read only adds cost. The $0.20 read price belongs to Claude Fable 5.2, since cache read pricing differs by model.